**`reconnect_max_attempts` in the Zoom plugin's RTMS bot example**

`config.reconnect_max_attempts` sets the limit on reconnect attempts for `ResilientRTMSConnection`, the reconnection class of the RTMS (Real-Time Media Streams) bot example in the Zoom plugin of Anthropic's knowledge-work-plugins repository. Once the `reconnectionAttempt` counter exceeds this value, the class logs that it is giving up, calls `cleanup()` and returns. The `cleanup()` method closes both the signaling WebSocket and the media WebSocket.

```javascript
if (this.reconnectionAttempt > this.config.reconnect_max_attempts) {
    console.error(
        `[RECONNECT] Giving up after ${this.reconnectionAttempt} attempts`
    );
    this.cleanup();
    return;
}
```